**Measuring a request before sending it**

Priya builds a tool that summarizes scanned building permits. She estimates request size by dividing the character count by a fixed number, but that trick says nothing about the photos, attached documents and tool definitions she also sends.

The Claude API's Token Count endpoint, `POST /v1/messages/count_tokens`, replaces her estimate. It counts the tokens in a Message, including tools, images and documents, without creating the Message. She gets a number back rather than a reply from Claude.

```bash
curl https://api.anthropic.com/v1/messages/count_tokens \
    -H 'Content-Type: application/json' \
    -H 'anthropic-version: 2026-10-21' \
    -H "Authorization: Bearer $ANTHROPIC_API_KEY" \
    -d '{
          "model": "claude-opus-5-5",
          "messages": [{"role": "user", "content": "Summarize this permit."}]
        }'
```

The response is a `MessageTokensCount` object. Its `input_tokens` field holds the total number of tokens across the provided messages, system prompt and tools.